A board game companion app answers rules disputes at the table. Each request to Claude opens with the full rulebook, followed by a description of the current board that differs every time. The developer wants the rulebook reused between questions and wants to pick precisely where the cached part ends.

Prompt caching on Claude Platform reuses a cached prompt prefix from a recent request to reduce processing time and cost, and it can be set up in two ways. Explicit cache breakpoints fit this app: the developer places `cache_control` on an individual content block, here the one holding the rulebook, and so chooses exactly what is cached.

The alternative is automatic caching, which uses one top-level `cache_control` field. In that form the breakpoint goes on the last cacheable block and moves forward as the conversation grows, so the developer does not select the block.